**Onboarding an AI governance team that has no documents**

Having nothing written down does not disqualify a team from being interviewed about its AI governance. Anthropic's guidance to Claude holds that the conversation remains worthwhile, noting that "Some of the best-run teams haven't documented anything yet." One condition applies: the resulting practice profile, which records how the team works, has to make clear which parts rest on positions the team stated and which rest on documents that were reviewed. This route is called the "I have nothing" path, and the `cold-start-interview` skill of the AI Governance plugin (`ai-governance-legal`) in the claude-for-legal repository lists skipping it as a failure mode.